A travel agency owner sees her trip-planning agent suggest places near the wrong town, and she suspects its searches assume a different place. Her contractor looks it up in `anthropic_beta_agents`, the data source that lists Claude Managed Agents in the Anthropic Terraform provider (public beta). The approximate user location for search result localization is held in:

```
items.tools.agent_toolset_20260401.configs.web_search.user_location
```

Four read-only String attributes describe it. `city` is the city name, and `region` is the region or state name. `country` is a two-letter ISO 3166-1 country code written in uppercase. `timezone` is an IANA timezone identifier, for example "America/Los_Angeles". Reading these four values tells the contractor which location the agent's `web_search` tool is configured to use when localizing results.